**Q: I kick off several sessions from `claude agents` and then forget about them. Can Claude Code alert me when one is stuck or done, and what happens to the finished code?**

Claude Code 2.1.198 covered both. It added background agent notifications in `claude agents`: a session fires the `Notification` hook when it needs input or when it finishes. The two values are:

```
agent_needs_input
agent_completed
```

As for finished work, background agents launched from `claude agents` began in that release to commit, push and open a draft PR when they finish code work in a git worktree. Previously they stopped to ask.